Three people came through a law school clinic on Monday, and the second-year student who interviewed them needs to tell her supervisor who should be looked at first. One has a court date in four days, one has a deadline in several weeks, and one has a problem the clinic doesn't normally handle.

The `/legal-clinic:client-intake` skill in Anthropic's claude-for-legal legal-clinic plugin has Claude give each intake one of four triage classifications:

- **Urgent:** deadline in days, safety issue, or irreversible harm imminent
- **Time-sensitive:** deadline in weeks, harm ongoing but not immediately irreversible
- **Standard:** no immediate deadline, can queue normally
- **May be out of scope:** outside the clinic's practice areas, flagged for referral assessment

Her three clients fit Urgent, Time-sensitive and May be out of scope. The label is a triage input only. Whether to accept a case remains the student's analysis and the professor's judgment.